The first prototype of a plant-care chatbot, written in C#, has stopwatch code and `Console.WriteLine` calls scattered around every request to Claude. Its author would rather see each call as a timed record without maintaining that code by hand.

The Anthropic C# SDK emits OpenTelemetry spans, which are records of individual operations within a trace. Collecting them takes a tracer provider, the OpenTelemetry object that listens to named sources and exports their spans. The provider subscribes to the SDK by adding the source name `com.anthropic.sdk.csharp*`:

```csharp
using Anthropic;
using OpenTelemetry;
using OpenTelemetry.Trace;

using var tracerProvider = Sdk.CreateTracerProviderBuilder()
    .AddSource("com.anthropic.sdk.csharp*")
    .AddConsoleExporter()
    .Build();

AnthropicClient client = new();
```

`AddConsoleExporter()` prints each span to the console, which suits a prototype run from a terminal. The provider has to be registered before the first call that should be traced.